Omar, a support lead, wants to pull weekly export files from AWS by chatting privately with `@Claude` in Slack, so he doesn't clutter the team channel. His admin has already connected an IAM role in Claude Tag, and Claude can reach AWS from the team channel, yet his direct messages fail.

Claude Tag distinguishes two kinds of session. An agent session, such as a Slack channel, is where Claude acts as an agent, its identity in that channel. A personal session, such as a direct message with `@Claude`, runs under the person's own account. Federated connections, including an AWS role connection, work only in agent sessions. Omar needs to make these requests in a Slack channel where the role's bundle applies.